An org with no wallets in Tres Finance gives a commit, the platform's on-chain data collection run, nothing to collect, so the user is sent to the `tres-wallets-upload` skill first. Having at least one onboarded wallet is one of three conditions for the run. The other two concern the TRES MCP: the tools `get_viewer`, `execute`, `build_query` and `introspect` have to be available, and a `get_viewer` call has to succeed with an `orgName`. Together they are the prerequisites of tres-data-collection-commit, a skill in the TRES Finance plugin for Claude Code.